# Worked example: a Team plan's pooled API credits

A small nonprofit on Claude's discounted Nonprofit Team plan wants to use the monthly Claude Platform credits that come with its subscription. It has three Standard seats and two Premium seats.

**Calculating the pool.** Team plans, including the discounted Nonprofit and Scientists versions, earn $20 per Standard seat and $100 per Premium seat, combined into one monthly balance.

- Standard: 3 × $20 = $60
- Premium: 2 × $100 = $200
- Total: $260 a month

The count uses the seats on the plan when the credits are granted, and the pool tops out at $500. A team with ten Standard and four Premium seats adds up to $600 but receives $500.

**Picking who claims.** Dana is an Owner on the Team plan and has the Billing role in the nonprofit's Claude Console organization. She meets both requirements: Primary Owner or Owner on the Team plan, and Owner, Admin, or Billing in the Console organization.

**Claiming.** On claude.ai, Dana opens **Organization settings > Billing**, selects "Link organization" under **API credits**, chooses the organization, reviews the Supplemental Credit Terms, and links it. The $260 appears in the organization's balance.

**Spending.** Two developers hold API keys in that organization, and both draw from the same balance. The organization also has purchased credits, but covered usage consumes the monthly credits before touching those.

**End of the cycle.** The developers spend $200. The remaining $60 expires when the billing cycle ends. With the same seats, a fresh $260 arrives for the next cycle, shortly after the plan payment goes through. On an annual plan, the credits arrive monthly.